`strictKnownMarketplaces` (the allowlist) and `blockedMarketplaces` (the blocklist) restrict which Git repositories a Claude Team or Enterprise organization's plugin marketplaces come from. An Owner adds one key or both under **Managed settings** at **Organization settings > Claude Code**. A GitHub repository is listed with an entry such as:

```json
{ "source": "github", "repo": "your-org/approved-plugins" }
```

Claude Code applies these lists to its own marketplaces as well, including Anthropic's official one. A plugin that a member installed in Claude Code from a marketplace the lists don't permit stops loading.